**Worked example: the webhooks from retiring a prototype on Managed Agents**

Priya is shutting down a prototype built on Claude Managed Agents. It consists of an environment, a memory store, a vault with two credentials and a scheduled deployment that she forgets about. Her endpoint subscribes to all the event types involved.

1. She archives the environment and receives `environment.archived`. Her cleanup script runs twice by accident, and the second archival sends nothing, because re-archiving an archived environment is silent. An update that changed no field would be equally silent: `environment.updated` needs at least one changed field.

2. That night the deployment's schedule triggers a run. An archived environment is a non-recoverable error, like a missing environment or an archived subagent, so the deployment pauses itself and `deployment.paused` arrives. A recoverable failure such as a rate limit would not have paused it. Had Priya requested the pause, the event type would have been the same.

3. She archives the memory store and gets `memory_store.archived`; a repeat would emit nothing. Her log shows two older `memory_store.created` entries although she made one store. That is possible because the event also fires when an Anthropic-operated process clones one of your stores.

4. Archiving the vault produces `vault.archived`, plus `vault_credential.archived` for the credentials archived through it.

5. A week later she deletes the archived resources. `environment.deleted` fires even though the environment was already archived. The vault produces `vault.deleted` and two `vault_credential.deleted` events, one for each credential. The archived memory store produces exactly one `memory_store.deleted`; its memories and versions go with it and send no events of their own.

The creation events from the project's start were `environment.created`, `vault.created` and `vault_credential.created`.